A team lead who lives in Vim reviews Claude Code's edits before every commit. He has disabled the `cc-plugin-diff` mod in `/plugin` and works outside fullscreen rendering, so `/diff` opens the earlier diff viewer. He wants to move around it with familiar letters.

The `DiffDialog` keybinding context, which reaches only that viewer, already includes them. `diff:nextFile` (Down, J) and `diff:previousFile` (Up, K) move between files in the file list. In the detail view, which shows one file's diff, the same actions scroll down or up one line.

`diff:previousSource` (Left) and `diff:nextSource` (Right) switch to the previous or next diff source. Escape runs `diff:dismiss`, which depends on location: from the detail view it returns to the file list, and otherwise it closes the viewer. Leaving from a file's diff therefore takes two presses of Escape.